**Code review: combining automatic and explicit caching in an agent loop**

The pull request adds Claude API prompt caching to an agent loop, with a 1-hour TTL (time to live) because side tasks leave gaps of 5 to 60 minutes between requests. The relevant request fields are:

```json
"cache_control": {"type": "ephemeral", "ttl": "1h"},
"system": [
  {"type": "text", "text": "<static instructions>", "cache_control": {"type": "ephemeral"}}
]
```

**Approved: the overall shape.** An explicit breakpoint on the last block of the static system prefix, paired with top-level automatic caching for the conversation tail, is the robust setup for agent loops wherever automatic caching is available. The costly shared instructions get a guaranteed read point no matter what later happens in `messages`.

**Blocking: the TTLs are out of order.** The system marker has no `ttl`, so it falls back to 5 minutes, while the automatic entry after it lasts an hour. Longer TTLs must precede shorter ones. Set the hour on both:

```json
"cache_control": {"type": "ephemeral", "ttl": "1h"},
"system": [
  {"type": "text", "text": "<static instructions>", "cache_control": {"type": "ephemeral", "ttl": "1h"}}
]
```

A 1-hour system marker followed by a 5-minute automatic tail would also be legal.

**Note for future edits: slot count.** A request has 4 breakpoint slots and the automatic breakpoint takes one of them. This request uses two. If explicit markers ever fill all 4 while the top-level field is present, the API returns a 400.

**Note for future edits: the last block.** Adding an explicit marker to the request's last block produces a 400 when its TTL disagrees with the top-level field. When the two agree, automatic caching simply becomes a no-op.